Claude Opus 4.5 and Claude Sonnet 4.5 both changed status on the Claude API in late November 2026, one week apart. Anthropic deprecated Claude Opus 4.5 on November 23, 2026, scheduled its retirement for January 22, 2027, and recommended migrating to Claude Opus 5.5. Claude Sonnet 4.5 went a step further on November 30, 2026, when it was retired outright, with Claude Sonnet 5.5 as the recommended upgrade. All of these dates are for the Claude API. The Model deprecations page lists the dates that apply on other platforms.